The staff portal at a ferry operator signs people in through an application that holds a secret, and an administrator plans to clone it. The copy would let developers of a timetable assistant log in from the command line to the company's self-hosted Claude Managed Agents server.

A clone would be the wrong type. Terminal login needs a native application, also called a "public" application, registered in the identity provider with these properties:

* It has no client secret.
* It uses the authorization code grant with PKCE.
* Its redirect URI is `http://127.0.0.1/callback`, though Microsoft Entra ID and providers that require a port need a different one.

Once the application exists, the administrator adds its ID as `login_client_id` to the provider's entry under `auth.issuers` in the settings file, lists `login_scopes` there, and restarts the servers.